**Q: Custom GitHub App is installed, secrets are stored. How does the Claude Code Action workflow actually use it?**

It takes two steps. The first, with `id: app-token`, runs `actions/create-github-app-token@v1` to generate a token from the app's ID and private key. The second runs `anthropics/claude-code-action@v1` and receives that token through its `github_token` input, alongside the Anthropic API key:

```yaml
steps:
  - name: Generate GitHub App token
    id: app-token
    uses: actions/create-github-app-token@v1
    with:
      app-id: ${{ secrets.APP_ID }}
      private-key: ${{ secrets.APP_PRIVATE_KEY }}

  - uses: anthropics/claude-code-action@v1
    with:
      anthropic_api_key: ${{ secrets.ANTHROPIC_API_KEY }}
      github_token: ${{ steps.app-token.outputs.token }}
```

The expression `steps.app-token.outputs.token` refers to the first step by its `id`. `APP_ID` and `APP_PRIVATE_KEY` are the repository secrets that hold the app's ID and the contents of its `.pem` private key file.